Full system prompts, tool configurations, paid agent runs and other people's sessions are all within reach of one bearer token when no allowlist is configured. The token's holder can enumerate a workspace's Claude Managed Agents with `list_agents`, read their definitions with `get_agent`, and launch any of them through `create_session` at the owner's expense. A `session_id` that is learned or merely guessed opens that session to reading, messaging, interrupting or archiving. The cause is workspace-wide visibility of agents and sessions in the Anthropic credentials used by the TypeScript MCP server quickstart in anthropics/claude-quickstarts.